The first letter is what separates the SDK spellings of two Plugins API fields for Claude Enterprise organizations. C# and Go code uses an uppercase start: `InstallationPreference` and `OrganizationInstallationPreferenceInherited`. Java and PHP code uses a lowercase start: `installationPreference` and `organizationInstallationPreferenceInherited`. One field carries a plugin's installation setting and the other reports whether the marketplace default is inherited. Their snake_case API names are `installation_preference` and `organization_installation_preference_inherited`.